**Onboarding letter: what a new teammate should know about Claude prompt caching**

Welcome to the team. You will meet prompt caching in your first week, so here is the short version.

When many requests begin with the same content, the Claude API can pick up from a cached copy of that opening portion, called the prefix, and skip processing it again. Requests become cheaper and faster. Look for this opportunity whenever a prompt carries many examples, a large body of context, fixed instructions for a task that repeats, or a conversation that runs for many turns.

Whether you must do anything depends on the product. With Managed Agents you do nothing, because caching is always on. Its entries use a 5-minute lifetime by default, and you can find cache reads and writes in the session's usage. The Messages API works the other way: you opt in with `cache_control`, either at the top level of the request or on blocks. Habits formed on Managed Agents make that field easy to omit in Messages API code.

The choice of platform does not rule the feature out. It has stable status on the Claude API, Microsoft Foundry, Claude Platform on AWS, Amazon Bedrock, Amazon Bedrock (bedrock-runtime), Claude Models on Google Cloud (Anthropic managed) and Claude Models on Google Cloud (Google managed).

You may also wonder what the cache keeps. Prompts and Claude's outputs are not stored. What persists is KV cache representations and cryptographic hashes, held in memory for the cache's lifetime and promptly deleted after expiry. The feature is eligible under zero data retention (ZDR), although restrictions apply to Covered Models.